**Delivering a tool result after the wait tool was withdrawn**

To send an async tool result through the Claude Messages API once a `tool_removal` block has taken the wait tool away, add the tool back in the same request. With a message thread, that means the continue request carrying the result. With no thread, append the message below after the last `user` message and resend it in `messages` on each later request too. The block doing the work is `tool_addition`, which references the wait tool's entry in `tools`:

```json
{"role": "system", "content": [{"type": "tool_addition", "tool": {"type": "tool_reference", "name": "wait"}}]}
```